**The Delegation-Diligence loop**

The Delegation-Diligence loop is a tool taught in Claude Academy's AI Fluency for Creative Work course for breaking down when and how to apply AI to your creative work. Delegation covers Problem Awareness, Platform Awareness and Task Delegation, while Diligence covers the Creation, Transparency and Deployment checks. Part of using the loop is knowing when to step back and not delegate at all.